Clock skew matters when a `spawn-runner` hook checks whether a work-order JWT, the token an on-demand runner registers with, has passed its `exp`. In Claude Code self-hosted environments (public beta for Team and Enterprise plans), the local clock is the wrong reference for that check. The hook should use the server's time, which comes from the `Date` header on the poll response and is blank if the gateway left that header out. It is delivered in `CLAUDE_RUNNER_ORDER_SERVER_TIME`.